**Offers that come after a roadmap is generated**

A finished roadmap may need a version for a particular audience, so Claude is instructed to offer one as an executive summary, as engineering detail, or in customer-facing form. Drafting communication about what changed on the roadmap is a second offer. Where a project management tool is connected, updating ticket statuses is offered as well. These offers are the final workflow step of roadmap-update, a skill in Anthropic's Product Management plugin.